A playbook position may not hold under the law that actually governs a SaaS contract, since a playbook uses a single governing-law preference everywhere and enforceability differs materially. To catch this, Claude is told to test the contract's governing law against the main points of divergence and report conflicts as: "Your playbook prefers [X], but this contract is governed by [Y] law where [X] is [unenforceable / restricted / subject to statutory override]. `[jurisdiction — verify]`" The procedure is called the jurisdiction delta check and appears in the saas-msa-review skill in Anthropic's claude-for-legal repository.